An administrator who sets `disableAllHooks`, the widest of Claude Code's mod controls, will find that `AGENTS.md` support keeps running. The same holds under `allowManagedHooksOnly`, `allowManagedModsOnly`, and `disableSideloadFlags`. None of these four settings touches a mod (a plugin whose code runs inside Claude Code) that comes with the product. Turning one off means using the separate switch that exists for it, because `AGENTS.md` support is among the mods built into Claude Code.